The baseline run is the paid way to measure cost per task in the `/claude-api cost-optimize` workflow. It executes the project's eval or, where no eval exists, replays a representative sample of real requests, then rolls up the Claude API `usage` tokens per task. Because it spends real API money, its expected cost is stated first, worked out from token estimates and live pricing; "estimated - pending Step 1" is an acceptable first answer. The user's approval is required before the run starts.